Running Claude Opus 5.5 by itself at `low` effort produced passing solutions at the lowest price in Anthropic's internal benchmark of 134 repository coding tasks on Claude Managed Agents (October 21 to 23, 2026): $2.92 USD per passed attempt. Claude Opus 5.5 at `medium` with Claude Haiku 5.5 subagents came next, at $4.81 USD with a delegation prompt and $4.86 USD without one. Claude Opus 5.5 alone at `medium` was last at $6.63 USD. The cheap result carried a cost in quality, since `low` passed 63.0% of attempts, the worst rate of the four, while `medium` alone passed 72.1%.